While reviewing message logs for a Model Context Protocol (MCP) client, Dmitri wonders why the user's answers to a paused task travel under their own method name. His first draft tried to send them back under the `id` of the message that asked the question.

MCP proposal SEP-2322 (created 2026-02-03) explains the design in its persistent, Task-based workflow. The client's `tasks/result` request and the server's reply, an `InputRequests` object describing the needed input, share one JSON-RPC `id`. In the proposal's example both use `"id": 3`. The client's answer, an `InputResponses` object, is a new client request with a new JSON-RPC `id` (`4` in the example), so it needs a method name of its own. The proposal named it `tasks/input_response`.

SEP-2322 has Final status and stands as a historical record. Dmitri confirms present-day requirements in the current MCP specification.